Projects in Claude Enterprise are eligible under Anthropic's Business Associate Agreement (BAA), which the Primary Owner accepts when activating HIPAA compliance, but only when they are projects in chat. Projects in other products are not covered. That exclusion applies even when those other projects are accessible to members of the organization.